**`execute_tool(name, args)`**

`execute_tool` is the single Python dispatcher that runs Claude's tool calls client-side in the Claude Cookbook's Cost Optimization example. It branches on the tool name and returns a string, either JSON from `json.dumps` or plain text. Terminal tools, the verdict tools listed in the `TERMINAL` dict, return `{"recorded": name, **args}` as JSON. In this shortened version, `CLAIMS` holds claim rows keyed by ID.

```python
def execute_tool(name, args):
    cid = args.get("claim_id", "")
    if name in TERMINAL:
        return json.dumps({"recorded": name, **args})
    if name == "calculate_payout":
        c = CLAIMS.get(cid, {})
        est, ded = float(c.get("estimate_usd", 0)), float(c.get("deductible_usd", 0))
        return json.dumps(
            {"claim_id": cid, "estimate": est, "deductible": ded, "payout": max(est - ded, 0)}
        )
    return json.dumps({"tool": name, "args": args, "result": "ok"})
```